The shared-URL rule for organization webhook endpoints (Claude API, beta) forbids two enabled endpoints from having the same `url`. An endpoint is a URL where Anthropic sends events about your organization, and any request under `/v1/organizations/webhooks` that would leave two enabled ones at a single address returns a `409`. The rule is about enabled endpoints, so the `state` field matters along with the `url`.